Kenji runs a small product team whose members often put questions to Zoom's AI assistant in its side panel. He would like to pull those exchanges into the team's internal wiki so useful answers are not lost.

The Zoom plugin's AI Companion Integration guide, in anthropics/knowledge-work-plugins, points to the Conversation Archives API, which it marks as new in September 2025. That API archives AI Companion panel conversations. The archives are fetched per user from `https://api.zoom.us/v2/users/{userId}/conversation_archive`, with an access token sent in an `Authorization: Bearer` header:

```javascript
async function getConversationArchives(userId) {
  const response = await fetch(
    `https://api.zoom.us/v2/users/${userId}/conversation_archive`,
    {
      headers: { 'Authorization': `Bearer ${accessToken}` }
    }
  );
  
  return response.json();
}
```

The guide describes API access to the panel as limited to archives only, and lists `user:read:admin` as the scope for reading user data for archives.